Claude's memory tool reaches AWS customers on Amazon Bedrock, on the separately listed Amazon Bedrock (bedrock-runtime), and on Claude Platform on AWS. All three carry it through the Messages API, and the model coverage on each is all models. With the tool enabled, Claude can request operations on files under the `/memories` path, and the developer's own handler runs them, so information from one conversation can be read back in a later one. Its status is stable on each of these AWS platforms.